How many handlers does a moving company's estimate bot need? Its developer wrote one function that prices a move, then started drafting more for the agent's built-in tools and for a calendar reached over MCP.

Those extra handlers have no place in Anthropic's Python reference loop for Claude Managed Agents, which needs Python 3.11 or later and `anthropic` 2.19.0 or later. The client executes just one event type, `agent.custom_tool_use`, meaning the developer's own functions. For a built-in call (`agent.tool_use`) or an MCP call (`agent.mcp_tool_use`), the loop does a single thing: it requests approval if the call's state is `ask`.

```python
state = states.get(call.id, call.evaluated_permission)
if state == "ask":
    return confirm
if call.type != "agent.custom_tool_use" or state in ("deny", "closed"):
    return None
```

Here `confirm` is the task that asks a person and sends the answer, and `None` means there is no client work. An approved built-in or MCP call never reaches the local pricing code.